Running an example MCP App server from Claude Desktop takes a command, `npx`, and three arguments: `-y`, the package name, and `--stdio`. These go in a named entry under `mcpServers` in `claude_desktop_config.json`, as with the ShaderToy example:

```json
{
  "mcpServers": {
    "shadertoy": {
      "command": "npx",
      "args": ["-y", "@modelcontextprotocol/server-shadertoy", "--stdio"]
    }
  }
}
```

Other examples use the packages `@modelcontextprotocol/server-map`, `@modelcontextprotocol/server-customer-segmentation`, and `@modelcontextprotocol/server-sheet-music`. Without a pinned version, each run gets the latest published release.